The `--all` flag of `ant auth logout` is how you end admin work in Claude's `ant` CLI when the profile used for the admin sign-in is the only one you have. With no other profile to activate, the admin profile would otherwise stay active, and commands that name no profile use the active one. The command revokes the tokens on the server and removes every profile and every credential.

```bash
ant auth logout --all
```